A QA tester is filing a bug against a new Windows desktop build with embedded meetings. She has little to report, because the app shows no error at all. It sits there, then gives up.

That silence is itself a clue. The Windows message loop guide in the Zoom plugin, a partner-built plugin in Anthropic's knowledge-work-plugins repository, lists four signs that a Zoom Windows SDK app lacks a message loop, the code that takes Windows messages off the queue and dispatches them. Callbacks never fire. Timeouts occur after 10 to 30 seconds. The SDK gives no error messages. Debug output shows "waiting..." but nothing happens.

All four follow from one cause: the SDK's callbacks are queued as Windows messages and stay undelivered until the app processes them. She can ask the developers whether their waiting code calls `PeekMessage()` or `GetMessage()`.